`bedrock.NewMantleClient` is what the Anthropic Go SDK provides for the `bedrock-mantle` endpoint of Amazon Bedrock, and it streams over SSE (server-sent events). The other endpoint, `bedrock-runtime`, which serves the `InvokeModel` API, is reached with `bedrock.WithLoadDefaultConfig(ctx)` or `bedrock.WithConfig(cfg)` instead. All three functions share one import path:

```go
import "github.com/anthropics/anthropic-sdk-go/v2/bedrock"
```